**The Files API as the file channel for Claude Managed Agents**

A Managed Agents session runs in a container, and files cross that boundary in both directions. Inbound, a developer uploads files and manages them so that sessions can use them as resources. Outbound, a developer downloads what the agent saved in `/mnt/session/outputs/`. One API, rooted at `/v1/files`, handles both.

The paths follow a simple division. The collection path `/v1/files` accepts new content: a `POST` uploads a file. Paths that carry an `{id}` act on one existing file, and there the HTTP method and suffix decide the outcome:

- `GET /v1/files/{id}` returns the file's metadata.
- `GET /v1/files/{id}/content` returns the file itself.
- `DELETE /v1/files/{id}` removes the file.

The two `GET` requests are easy to confuse because they differ only by the `/content` suffix. The shorter path describes a file, and the longer one delivers it.

In the TypeScript SDK, each operation is a method in the beta namespace, under `client.beta.files`:

```ts
await client.beta.files.upload({ file });           // POST /v1/files
await client.beta.files.retrieveMetadata(id);       // GET /v1/files/{id}
const response = await client.beta.files.download(id); // GET /v1/files/{id}/content
await client.beta.files.delete(id);                 // DELETE /v1/files/{id}
```

`upload` takes an object with a `file` property, whereas the other three take the file's ID directly. `download` yields a `Response` object, so the file's contents are read from that response.

A fifth operation, List, completes the set. It is a `GET` on the collection path and accepts a `scope_id` filter for narrowing results to a single session's outputs.